**Model effort and initial session events for Managed Agents in Java**

Model effort in Claude Managed Agents gained Java support on 2026-07-22. Initial session events were added that day too, along with delta streaming for threads. A developer checking which Anthropic Java SDK release introduced any of these three will find that it was version 2.50.0.